Choosing between a direct message and a message to everyone depends on whether a receiver is selected, in the React chat example that the partner-built Zoom plugin in anthropics/knowledge-work-plugins gives for the Zoom Video SDK for Web.

```typescript
if (selectedReceiver) {
  await chatClient.send(inputValue, selectedReceiver);
} else {
  await chatClient.sendToAll(inputValue);
}
setInputValue('');
```

Two checks run before this and stop the send: blank input after trimming, and a privilege of `ChatPrivilege.NoOne`, meaning the user cannot send chat. `setInputValue('')` is reached only when the awaited call succeeds. The function containing this logic is `sendMessage`.